A Claude Skill has a name and a description, and these two things drive its activation. After the skill has been added, the user simply describes a task to Claude. When that request references the skill's name or its description, Claude recognizes the match and loads the skill automatically. Mentioning a task related to a QBR (quarterly business review) skill's name or purpose, for example, lets Claude bring in that skill.